**Is there a way to hot-swap the model mid-conversation?**

*With my old Messages API loop I could just pass another model name on the next call. I assume a Claude Managed Agents session lets me do the same before our model is retired?*

It doesn't. In Claude Managed Agents (beta), an existing session can't change its model, and a model change on the agent takes effect on the next session you create. After the session's agent model is retired, every new turn in that session fails with a `session.error` event whose type is `model_request_failed_error`.

The remedy is to update the agent to a supported model and create a new session with the updated agent. Do this before the date on the Model deprecations page so that users aren't left in sessions that can no longer answer.